**Checking which gating hooks have a `.catch`**

Mod authors who want to know whether the hooks they register at gating sites include a `.catch` got a report for it on October 5, 2026. Version 2.1.290 of Claude Code added a listing of every such hook along with that answer. The listing comes from `claude plugin validate`, and its `--json` output names the field `gatingHooks`.